Network requirements for MCP tunnels in Claude Enterprise cover three subjects: hostnames, ports, and forward proxy settings. They matter to whoever prepares the environment for the tunnel stack, the software that runs on your pods or hosts and receives the tunnel's requests through a tunnel client. The stack can be deployed on Kubernetes with Helm or on a Linux host with Docker Compose.